To establish where a company's leave data lives, the employment-legal plugin in Anthropic's claude-for-legal repository has Claude ask two linked things during setup. One is whether an HR information system (HRIS) tracks leave, with Workday, BambooHR, Rippling and ADP given as examples. The other is whether the legal team can read it. Only an HRIS with legal read access gets recorded by name. A missing system, a missing leave module or a lack of legal access each produces the entry "manual". This question opens Part 3, the 3-4 minute seed-documents stage of the `cold-start-interview` skill.